On launch morning, caseworkers at a veterans' services office report that they cannot get into Claude for Government. Their administrator is puzzled, because he completed every required setup step and signs in fine with the link emailed to him. He had postponed linking the office's identity provider. That is a likely cause: in the tenant setup wizard, **Connect single sign-on** isn't a required step, but members can't sign in until it is connected. Until then, only tenant administrators and Primary Owners can sign in, by emailed link, which explains his own access. He should connect the provider in the wizard's Single sign-on step and then use **Test sign-in** on that step to check that it works. People then sign in from a Claude app or the web portal and are sent to the provider.